**Questions and answers: who sees a plant's numbers in Claude for Manufacturing**

*Which figures get special handling?*
Step 10 of the `onboarding` skill in the Claude for Manufacturing plugin covers four commercial rates: labor rate, burden rate, margin rules and downtime cost per hour. The full rule for them is kept in the plugin's `shared/secret-config.md`.

*Why record the values at all, instead of noting who has them?*
Two skills, `quote-build` and `daily-production-report`, need the real numbers in order to price without asking again.

*Is the plant told where the numbers go?*
Yes, before Claude asks for any. The skill's instruction is to explain that they go onto the plant's private rates page in their Claude account, not the setup page and not a customer quote. Setting `MFG_*` environment variables is available as the stricter route.

*Where are rates stored?*
In an `MFG_*` variable or in the rates file. A file that could be committed, or copied between customers, is never used.

*Which outputs may display them?*
Internal ones: the cost-basis sheet, the internal margin line and priced downtime.

*Which outputs may not?*
Anything customer-facing, along with the setup summary, the config profile page, the gaps list, sample data and logs.

*Do standard cost and scrap costing basis follow the same rules?*
No. The skill exempts both because they are held in the ERP, where plenty of internal people can already see them.

*Can a password be handed over in chat the way a rate can?*
No. A typed rate can go into the approval draft, but credentials are never accepted that way. If a token, password or API key is pasted, the skill directs Claude to refuse it, to avoid ever repeating it, and to tell the user to rotate it.